Domain helpers are one layer of the Zoom Video SDK Flutter wrapper, and each one corresponds to an area of functionality. The video-sdk skill in the partner-built Zoom plugin, part of Anthropic's knowledge-work-plugins repository, lists eight such areas: audio, video, chat, share, recording, live transcription, phone and subsession.